Valid state codes for use in the other CMS tools are available from the CMS Coverage MCP connector through `cms_states`. A list of Medicare Administrative Contractors with their jurisdictions, narrowed if desired by state or by contract type, comes from `cms_contractors`. The tool reference in the Prior Authorization Review Skill, found in Anthropic's anthropics/healthcare repository on GitHub, documents the two tools.